**`workspaces.serviceAccounts.add` and `workspaces.serviceAccounts.list` (Anthropic TypeScript SDK, beta)**

`client.beta.organization.workspaces.serviceAccounts.add` adds a service account to a workspace by sending POST `/v1/organizations/workspaces/{workspace_id}/service_accounts`, and it returns a `BetaServiceAccountWorkspaceMember`. `client.beta.organization.workspaces.serviceAccounts.list` lists the service accounts of a workspace by sending GET to the same path, and it returns `BetaServiceAccountWorkspaceMembersPageCursor`. Both are beta methods of the Anthropic TypeScript SDK, and both take the workspace ID as first argument.

```ts
client.beta.organization.workspaces.serviceAccounts.add(workspaceID, { ...params })  // POST
client.beta.organization.workspaces.serviceAccounts.list(workspaceID, { ...params }) // GET
```